**Thinking and effort in Claude Opus 5.5**

Two things govern how much Claude Opus 5.5 reasons before it replies: the request itself and the effort level, a setting that controls how long the model thinks. Thinking is always on for Opus 5.5, and the model decides how much of it a task needs from those two inputs. For that reason Anthropic, in guidance dated November 12, 2026, recommends deleting "think hard" and "think carefully" from prompts. When Anthropic removed those lines in its own testing, replies started sooner and quality showed no clear drop.

The default effort level for Opus 5.5 is Medium, and Anthropic advises starting there. On Anthropic's coding and knowledge-work evaluations, Opus 5.5 at Medium matched or beat Opus 5 at High. Higher settings think longer and cost more, and they do not always produce better work. The recommended moment to move up to High is when Medium stalls.

An early tester reported a similar result. Zimu Li, Member of Technical Staff at Factory, said: "Claude Opus 5.5 is the first model we'd default to at medium effort. In our testing it matched Opus 5 on high effort, while using 20 to 25% fewer output tokens."

Changing the level in Claude takes two steps. The user clicks the model name next to the send button and then chooses Effort.